**Troubleshooting: an organization plugin won't upload or doesn't reach members**

These entries cover organization plugin marketplaces on Claude Team and Enterprise plans, which owners manage in Organization settings > Plugins & skills.

**The upload is rejected.** Three causes are common: the file is larger than 200 MB, it isn't a valid ZIP, or the marketplace already holds 1000 plugins. Check the size and format, and remove unused plugins if the marketplace is full. With skill and plugin scanning turned on, a plugin flagged for malicious content can also be refused. Read the stated reason, fix the issue, and upload again.

**Members can't see the plugin.** Look at its installation preference, the setting that controls how members get a plugin. "Not available" hides it. Also confirm that Cowork and Skills are both enabled for the organization.

**Only the person who uploaded it has it.** A plugin uploaded through a member's own Customize menu installs for that member alone and isn't distributed to the organization. If sharing is turned on, the member can share it with specific colleagues or groups.

**Members still have the old version.** An update takes effect on each member's next session or plugin refresh. Claude Code users receive it the next time they start Claude Code. If it still doesn't show, check the plugin version in the marketplace to confirm that the upload succeeded.

**The catalog shows `deployment-tools` where a friendly title was expected.** That string is the plugin's slug, which must be lowercase words joined by hyphens, 64 characters at most. The author can set a `displayName` to show a readable name.